Priya has joined a team that builds a tutoring app on Linux, and she wants a simple way to sort the media calls she keeps meeting. Some send her own camera, some pull in other people's video, and some feed in generated sound.

The SDK architecture guide in the video-sdk skill of the partner-built Zoom plugin (in the anthropics/knowledge-work-plugins repository) gives her that sorting. It describes a three-step pattern for the Zoom Video SDK for Linux: get a singleton or helper, implement a delegate, then "Subscribe & Use". The third step splits into three sub-patterns:

- Pattern A controls your own streams via Helpers, such as `getVideoHelper()`.
- Pattern B receives data from others via Pipes, such as `user->GetVideoPipe()`.
- Pattern C injects custom data via Virtual Devices, such as `session_context.virtualAudioMic`.

Her camera falls under A, a student's video under B, and generated sound under C.